`error.details.repositories` lists the problem entries when the Claude Tag API (beta, Claude Enterprise organizations only) returns `repository_not_available` with status `400`. Each listed entry was being added to a Bundle and names nothing that Claude's GitHub App reaches in a GitHub organization connected in claude.ai. The message is:

```text
an entry names nothing that Claude's GitHub App reaches in a GitHub organization connected in claude.ai; `details.repositories` lists each one
```

Check each entry against the connection in claude.ai and against the App's installation.